**CrowdSec skill for Claude: how to use it**

The CrowdSec skill for Claude is used by describing what is needed in natural language. Its Claude marketplace listing suggests these prompts:

- "Install CrowdSec and set up the nginx bouncer"
- "Enroll my Kubernetes cluster in the CrowdSec Console"
- "Enable the WAF/AppSec component for my web app"
- "Why isn't CrowdSec detecting SSH brute-force attacks?"
- "Migrate my fail2ban setup to CrowdSec"
- "Check CrowdSec health and show me current metrics"